**Q: Once Claude has the domains reps acted on, how does Common Room's ROI skill find the matching Salesforce accounts and deals?**

Path A (action-first domain match) of the roi-attribution skill in the partner-built Common Room plugin uses two `commonroom_list_objects` queries.

The first uses objectType `Object` with the Account's `cot_` id, its object type id from the catalog. It applies `stringListFilter any` on the Account's domain field, with at most 50 domains per call, and also a nested Opportunity group:

```
{"type":"and","target":"Object","objectConfigId":"<opp cot>","targetAssocPaths":null,"clauses":[type/stage filters, created after window start]}
```

The second fetches those accounts' opportunities. It queries the opportunity `Object`, filtered to records created after the window start, with a nested Account group whose domain filter is `any [matched domains]`.